**The event `id` in organization webhook deliveries**

The event `id` identifies an event that Anthropic delivers to an organization webhook endpoint (Claude API, beta), and it has the same value as the delivery's `webhook-id` header. Anthropic might send one event to an endpoint more than once, and each copy keeps the same `id`. Deduplicate on this value: when a delivery arrives with an ID your handler has already processed, it is a repeat of that earlier event.